Google Drive, Slack, GitHub and Salesforce are not Atlassian products, yet Claude Code can reach them through an Atlassian plugin. They are examples of a user's connected third-party data sources, which count as part of the work context along with Jira, Confluence and Bitbucket content. The marketplace listing for Atlassian Teamwork Graph CLI names these four services among the sources that the plugin connects.